`meetingsdk-web` is Zoom's NPM package for embedding meetings, hosted at github.com/zoom/meetingsdk-web. Its companion, `meetingsdk-web-sample`, is the Web sample for the Zoom Meeting SDK and covers both Component View and Client View. The Zoom plugin in Anthropic's knowledge-work-plugins repository lists the two among Zoom's official Meeting SDK samples, recording 324 stars for the package and 643 stars for the sample.